**I clicked Disconnect on Microsoft 365 in Claude. My personal account is fully unlinked now, correct?**

Claude's access is gone, but one thing remains on Microsoft's side. Disconnecting a personal Microsoft account, which you do by finding Microsoft 365 in your connected services and clicking "Disconnect," means Claude no longer reads or changes anything in that account. The permission you granted to Claude, however, stays active in your Microsoft account until you remove it there yourself. To finish, sign in to Microsoft and remove it where you manage the apps that have permissions for your account. Personal accounts are an option on Free, Pro, Max, and Ultra plans.